Pressure to show an edit can build at the end of a Claude API cost review, even after every candidate saving has fallen short of the ranking floor (the bar for being recommended). Inventing a lever to fill that gap is the wrong response in `/claude-api cost-optimize`. The cost profile, with its skipped levers and reasons, is still delivered, and the successful outcome recorded in place of diffs reads "no changes recommended".